# Design note: a read-only inventory job built on the Anthropic Go SDK

An inventory job needs to record an organization's Academy enrollments, connectors, connector requests, connector request blocks and telemetry destinations without changing any of them. The Anthropic Go SDK exposes all five as beta resources under `client.Beta.Organization`, and every call below is an HTTP GET.

Each `List` method takes a context and a params value, and returns `*pagination.PageCursor[T]` plus an error.

| Method | Path | Params type | `T` |
|---|---|---|---|
| `Academy.Enrollments.List` | /v1/organizations/academy/enrollments | `anthropic.BetaOrganizationAcademyEnrollmentListParams` | `anthropic.BetaAcademyEnrollment` |
| `Connectors.List` | /v1/organizations/connectors | `anthropic.BetaOrganizationConnectorListParams` | `anthropic.BetaConnector` |
| `ConnectorRequests.List` | /v1/organizations/connector_requests | `anthropic.BetaOrganizationConnectorRequestListParams` | `anthropic.BetaConnectorRequest` |
| `ConnectorRequestBlocks.List` | /v1/organizations/connector_request_blocks | `anthropic.BetaOrganizationConnectorRequestBlockListParams` | `anthropic.BetaConnectorRequestBlock` |
| `TelemetryDestinations.List` | /v1/organizations/telemetry_destinations | `anthropic.BetaOrganizationTelemetryDestinationListParams` | `anthropic.BetaTelemetryDestination` |

For looking up a single item, four of the five have a `Get` method that returns a pointer to the same element type:

- `Connectors.Get` takes `connectorID` and `anthropic.BetaOrganizationConnectorGetParams`, and appends /{connector_id} to the list path.
- `ConnectorRequests.Get` takes `directoryConnectorID` and `anthropic.BetaOrganizationConnectorRequestGetParams`, and appends /{directory_connector_id}.
- `ConnectorRequestBlocks.Get` takes `directoryConnectorID` and `anthropic.BetaOrganizationConnectorRequestBlockGetParams`, and also appends /{directory_connector_id}.
- `TelemetryDestinations.Get` takes `destinationID` and `anthropic.BetaOrganizationTelemetryDestinationGetParams`, and appends /{destination_id}.

Academy enrollments are the exception. `List` is their only method, so the job has no single-enrollment lookup to offer. `Connectors` fits a read-only job completely, since `Get` and `List` are the only two methods defined directly on it.